**Q: We're a small team and I may end up doing the whole Claude-plus-Azure key project alone. Which hats do I have to wear?**

You need roles on two sides to set up a customer-managed encryption key (CMEK) with Azure Key Vault.

In Claude, you must be an Organization Admin on Claude Platform, or an Owner or Primary Owner on Claude Enterprise. On Enterprise, check first which features turn off or change under CMEK.

Azure requires two separate sets of rights. On the vault, you must be able to create keys and assign role-based access control (RBAC) roles. In the Microsoft Entra tenant, you must be able to create service principals, which takes Application Administrator, Cloud Application Administrator, or an equivalent custom role.